A designer who codes a little wants his studio's AI agent to answer on tickets. The setup has several parts on two different services, and he is unsure which has to come first.

The Linear × Claude Managed Agents quickstart in the anthropics/claude-quickstarts repository offers a guided setup that takes three commands:

```bash
cd managed-agents/linear
bun install
claude "walk me through setting this up"
```

The last command has Claude read the project's `skill.md`, the file that holds the mental model, gotchas, setup checklist and debugging notes, and drive the rest. Claude walks through the Linear OAuth app, the agent and webhook, the env vars and `bun run dev` in the order that works. He still needs the prerequisites, including Bun, the `ant` CLI 2.0 or later, a public HTTPS tunnel such as ngrok, admin rights on a Linear workspace and Anthropic auth.